**I'm defining a custom HubSpot property and the body wants both `type` and `fieldType`. Which values are allowed for each?**

They are two separate fields with separate sets of values, both sent when you create a property with `POST /crm/v3/properties/{type}`. According to the HubSpot plugin's API reference in anthropics/claude-tag-plugins, a HubSpot CRM property's `type` is one of seven values: `string`, `number`, `date`, `datetime`, `enumeration`, `bool` or `phone_number`.

Its `fieldType` is one of twelve values: `text`, `textarea`, `number`, `date`, `select`, `radio`, `checkbox`, `booleancheckbox`, `file`, `html`, `phonenumber` or `calculation_equation`.

The phone values are easy to confuse. The `type` is spelled `phone_number` with an underscore, while the `fieldType` is `phonenumber` without one.